**Is Figma's use of Claude only about making individual designers work faster?**

No. Speed is part of it, but Anthropic's case study on Figma makes a second claim: beyond individual productivity, Claude democratizes who can contribute to product development. Alex Mullans, a product manager at Figma, put it this way: "Everyone across the organization can contribute more effectively to the design process." His examples were product managers producing visual prototypes and engineers mocking up interfaces. The case study describes Figma Make, the Claude-powered product that builds interactive prototypes or apps from descriptions or existing Figma designs, as the tool that brings people outside the design role into that work.